Priya runs operations software for a yoga studio chain. Her tool already inserts classes into Zoom Calendar, and now she wants it to shift a class to another instructor's calendar and show every occurrence of a weekly session. She wonders whether the permission for inserting events is the one to use.

In the Zoom plugin's granular scopes reference, found in Anthropic's knowledge-work-plugins repository, specialized Zoom Calendar event operations carry their own OAuth scopes (named permissions), each with an `:admin` variant. Moving an event from one calendar to another is listed under `calendar:write:move_event`. Listing all instances of a recurring event is `calendar:read:instance_event`. Two more follow the pattern: `calendar:write:quick_add_event` for quick adding an event and `calendar:write:import_event` for importing one. Priya's two features call for the move and instance scopes, or their admin forms, `calendar:write:move_event:admin` and `calendar:read:instance_event:admin`.